Overnight, a localization pipeline translates thousands of lines of video-game dialogue with Claude. A handful of rows come out without a translation because Claude declined them, and the script simply resends each one to the same model.

The Claude Messages API marks a declined request with `stop_reason: "refusal"`. The handling has two steps: read the response's `stop_details` field, then retry on a fallback model, meaning another model that the application has chosen as a backup. In Python, with `fallback_model` holding that model's name:

```python
response = client.messages.create(
    model="claude-opus-5-6", max_tokens=1024, messages=messages
)
if response.stop_reason == "refusal":
    print(response.stop_details)
    response = client.messages.create(
        model=fallback_model, max_tokens=1024, messages=messages
    )
```

A refusal arrives in a successful response, so error handling alone does not catch it. If a request enables Resumable Messages (beta), use that feature's steps for `refusal` in place of this code.